Logo uploads and removals on a Linked billing app's **Appearance** tab work differently depending on the app's status in the Claude Console. On a live app, a dialog box opens: **Send to review** applies the change, and canceling leaves the existing logo as it was. When the status is **Testing**, **In review**, or **Not approved**, the change saves as soon as you upload or remove the logo, with no confirmation. Linked billing belongs to Claude Platform OAuth, which is a beta.